Writing code, reviewing it, monitoring production and finding the root cause of incidents together make up an engineering lifecycle, and Ramp has agents running across all of it. That description appears in a claude.com conversation whose topics included Claude Code setups, loops versus dynamic workflows, and building with future models in mind. Ramp's CTO, Rahul Sengottuvelu, and Staff Software Engineer Austin Ray were the guests on this episode of Office Hours with Boris Cherny.